Guests at a campsite booking site are waiting, and the admin wants evidence that Claude's link to the availability tools has accepted its replacement credential.

The link is an MCP tunnel in Claude Enterprise on Docker Compose, and the new connect token is already in `data/connect-token`. To put it into use, he recreates the tunnel client from the install's deployment directory and then reads its log:

```bash
docker compose up -d --force-recreate --no-deps tunnel-client
docker compose logs tunnel-client
```

A good log meets two conditions: it shows `relay authenticated`, and it has no `at capacity` line. If either condition fails, he looks up the cause among the documented tunnel client errors. If the tunnel's certificate authority (CA) was revoked, replacing it comes next.